**Versioning scheme of the `Anthropic` package?**

*C# SDK for the Claude API. SemVer or not? Short answer please.*

Generally yes: the `Anthropic` C# package follows the conventions of SemVer 2.0.0 (Semantic Versioning, where breaking changes normally call for a new major number). Two kinds of backward-incompatible change are allowed to ship under a minor version instead:

1. Changes to library internals that are public in the technical sense but aren't meant or documented for outside use.
2. Changes that, in practice, aren't expected to affect the vast majority of users.

The major number carries one more meaning in this SDK. It fixes the Claude API version that your requests use, namely the one that was current when that major was released.